**New to this. My Claude agent makes lots of tool calls and the old outputs are filling up the context window. Is there something that drops them automatically?**

There is: a context editing strategy on the Claude API called `clear_tool_uses_20250919`, which removes old tool results once a threshold is exceeded. You add it to the `edits` list of the `context_management` parameter. `trigger` sets the input-token threshold, `keep` sets how many recent tool uses to retain, and `clear_at_least` takes an input-token amount:

```python
{"type": "clear_tool_uses_20250919",
 "trigger": {"type": "input_tokens", "value": 5000},
 "keep": {"type": "tool_uses", "value": 2},
 "clear_at_least": {"type": "input_tokens", "value": 2000}}
```

These values come from the Claude Cookbook demo for Claude Sonnet 4.6 (May 22, 2025), where 5,000 was a deliberately low threshold and 30-40k was recommended for production. The feature was beta, requiring the flag `context-management-2025-06-27`.